# Code Review: A Weather Agent on Claude Sonnet 5.5

The submission uses the Anthropic Python SDK with adaptive thinking on `claude-sonnet-5-5`. The variable `full_conversation` holds the message history, `response` is Claude's latest message, and `tools` is the list of tool definitions.

```python
def weather(location):
    return weather_data.get(location)

kept = [b for b in response.content if b.type == "tool_use"]
full_conversation.append({"role": "assistant", "content": kept})

for block in response.content:
    print(block.text)

count = client.messages.count_tokens(model="claude-sonnet-5-5", messages=full_conversation)
```

**Comment 1: the history is filtered.** `kept` drops the thinking. On Claude Sonnet 5.5, thinking blocks are signed and tied to the conversation so far, so each follow-up request must return earlier assistant content unmodified, with `thinking` and `redacted_thinking` blocks included.

**Comment 2: the lookup expects a bare city name.** Claude Sonnet 5.5 may pass "Paris, FR", which does not match a table keyed by "Paris". Trim the input before the lookup.

**Comment 3: the print loop assumes that every block is text.** Branch on `block.type`. Only a `text` block is read through `block.text`; a `thinking` block offers `block.thinking` and `block.signature`, and a `redacted_thinking` block offers `block.data`.

**Comment 4: the token count ignores the tools.** Add `tools=tools` so that tool definitions are included, and read the number from `input_tokens` on the result.

Revised version:

```python
def weather(location):
    location = location.split(",")[0].strip()
    return weather_data.get(location, {"error": f"No weather data available for {location}"})

full_conversation.append({"role": "assistant", "content": response.content})

for block in response.content:
    if block.type == "thinking":
        print(block.thinking)
    elif block.type == "redacted_thinking":
        print(len(block.data))
    elif block.type == "text":
        print(block.text)

count = client.messages.count_tokens(
    model="claude-sonnet-5-5", messages=full_conversation, tools=tools
).input_tokens
```